A 429 hit while validating a stored OAuth credential is treated as temporary in Claude Managed Agents (beta), as are 5xx responses and network failures. The `mcp_oauth_validate` call, which diagnoses refresh failures on `mcp_oauth` vault credentials, reports these as `unknown` in its top-level `status`, and the advice is to wait and try again. A lost grant, or a refresh that the OAuth server rejected with a 4xx, calls for the end user to re-authorize and shows up as `invalid`. A working token needs nothing from you and shows up as `valid`.